Leila heads IT at a marketing agency and has ten minutes in a budget meeting to justify a proxy project. Her director asks what the agency gains from limiting the office network to its own Claude account, since staff already have company logins.

The project is Tenant Restrictions, offered to members of Enterprise plans and Console organizations. The proxy injects the `anthropic-allowed-org-ids` header, and Anthropic blocks organizations that aren't listed in it. Leila can name four security benefits. Data loss prevention comes from blocking personal account usage on corporate networks. Compliance means enforcing data residency and access policies. Shadow IT control means preventing unauthorized Claude usage. Finally, an audit trail gives complete visibility into access attempts. Company logins alone leave personal accounts usable at the office, and the first benefit addresses exactly that gap.